**Which settings cover the gap between launch and download**

Between starting up and fetching fresh settings from the Enterprise Admin Console, Claude Desktop relies on the portion of its previous download that it retained. A managed profile on the device (macOS configuration profile, Windows registry policy, or Linux managed settings file) doesn't fill that gap with its own values. Whether the console stops updates in this window depends on one switch. When it was off, the console imposes no update block before the download. When it was on, releases from 7.37095.0 remember it. That switch is **Block auto-updates**.